Before switching on data retention to fix a failed Claude API call, check whether the organization actually has access to the model, and let the account team confirm it. This order matters for one model family, where the missing-retention error is a 404 `not_found_error` instead of the usual 400 `invalid_request_error`. A 404 there may point to the 30-day retention requirement, or it may mean access was never in place. The models that behave this way are the Claude Mythos models.